Anthropic's MCP Server Evaluation Guide, a reference file in the mcp-builder skill, explains how to write questions that test whether an LLM can work with an MCP server's tools. It rates a question as poor if a straightforward keyword search is enough to answer it, and illustrates the problem with this pair:

```xml
<qa_pair>
   <question>Find the pull request with title "Add authentication feature" and tell me who created it.</question>
   <answer>developer123</answer>
</qa_pair>
```

Because the exact title is supplied, one search finds the item. The guide notes that no deep exploration or understanding is required, and no synthesis or analysis is needed.